A lab researcher used to plotting graphs is wiring up close-up views of microscope slides for claude-fable-5. She treats y as height above the bottom edge, so a request for the top of a slide returns a crop of the bottom.

The Claude Cookbook zoom tool uses a different convention. Claude requests a region as pixel coordinates (x1, y1)–(x2, y2). The origin (0, 0) is the top-left corner, x increases to the right, and y increases downward. A request for (0, 0)–(400, 300) therefore covers the upper-left area, 400 pixels wide and 300 pixels tall, and larger y values move toward the bottom.

These are absolute pixels, not 0–1 fractions, and they refer to the image Claude saw. She should resize the slide before uploading to the size Claude sees, so the coordinates map 1:1 onto her copy.